A restart should not wipe out a conversation with a hosted Claude Agent SDK agent. Resuming afterwards depends on two things: the transcripts, and the map that ties each caller's `session_id` to the ID the SDK generated. The Python server in the Claude Cookbook recipe "Hosting your agent" stores that map alongside the transcripts in one location, and docker-compose backs the location with a mount of `./sessions`. Inside the container, that location is `/data`.